Removing one outdated pattern at a time from support-desk prompts produced two distinct effects on Claude Opus 5. Accuracy recovered when Anthropic dropped contradictory rules, a retired thinking setting, or a homemade scratchpad that clashed with the model's own thinking. Tickets got cheaper when "verify twice" went, and nearly as much cheaper without "be maximally thorough." The first group is text that no longer fits the model, and the second is over-obeyed instruction; both are legacy prompt patterns.